**How a multi-line test module arrives from Claude**

A new file from Claude's text editor tool reaches the application as one string, however many lines it has. Each line break is written `\n` in the JSON, so a `unittest` module bound for `test_primes.py` looks like this in shortened form:

```json
{
  "command": "create",
  "path": "test_primes.py",
  "file_text": "import unittest\nimport primes\n\nif __name__ == '__main__':\n    unittest.main()"
}
```

The application writes that string to the given `path`. The command at work is `create` of `str_replace_based_edit_tool` in the Claude Messages API, and the string's key is `file_text`.